An engineering manager at a language school needs a starting codebase for an app that runs inside Zoom. He wants one that Zoom itself wrote and has touched recently.

The zoom-apps-sdk skill in the partner-built Zoom plugin for Claude marks two of Zoom's official sample repositories as active. `zoomapps-sample-js` is a Hello World app in vanilla JavaScript, last updated Dec 2025, on Zoom Apps SDK version ^0.16.26. `zoomapps-advancedsample-react` is an advanced sample built with React and Redis, last updated Oct 2025, on SDK version 0.16.0.

They live at https://github.com/zoom/zoomapps-sample-js and https://github.com/zoom/zoomapps-advancedsample-react. The vanilla JavaScript one already uses `^0.16.26`, the version of `@zoom/appssdk` that the skill recommends for new projects. Of the other five official samples in the skill's list, three are marked stale and two have no status given.